**`stop_reason: "tool_use"` with a pending advisor call**

`stop_reason: "tool_use"` replaces `"pause_turn"` when an executor model leaves a call to Claude's advisor tool pending and has also called one of your client tools in the same turn. The advisor tool (`advisor_20260301`, beta in the Messages API) is the server-side tool through which the executor consults a higher-intelligence model. Run your tool and send back the `tool_result` blocks. The pending advisor call then runs at the start of that next request.